David Humphreys, CEO of TAMKO Building Products, told Anthropic that the hardest habit to change in adopting AI is how people were taught to look things up, which he called the card catalog method. The bigger shift, in his view, is letting AI tell you what to do instead of assuming you already know. He also rewarded those who led the way. An assistant general manager who took part in the breakthrough at the Columbus, Kansas, plant was moved out of it to become TAMKO's AI evangelist and lead its AI Operations Task Force, going plant by plant.